Plans to speed up a client-side tool handler may seem unrelated to anything the agent wrote, yet they still depend on how the run was organized. In Claude Managed Agents (beta), a fix aimed at a finished run's speed, cost or quality waits until the agent's plan for that run has been read, wherever the fix lands. If the user declines the paid turn or the text is unavailable, the edit proceeds as a stated inference. That plan is the run's dynamic workflow.